After switching clouds, a fitness-wearables company needs its coaching agent's uploads to land in Google Cloud Storage. An engineer changes one word in the Kubernetes values file, `azure` to `gcs`, and leaves the `account` and `container` fields as they were.

The whole value has to change. In self-hosted Claude Managed Agents, `server.config.files.store` names the file store for the Files API (in preview), and each bucket backend has its own fields, nested under a key that matches `backend`:

```yaml
# Amazon S3
store: {backend: s3, s3: {bucket: <bucket>, region: <region>}}

# Google Cloud Storage
store: {backend: gcs, gcs: {bucket: <bucket>}}

# Azure Blob Storage
store: {backend: azure, azure: {account: acmecmafiles, container: files}}
```

S3 takes `bucket` and `region`, Google Cloud Storage takes only `bucket`, and Azure takes `account` and `container`. The engineer replaces `store` with the second form and fills in the bucket name.